"Who actually runs this group, and until when?" A newcomer asked Diego that question in chat, and the answer existed only in his head. Diego facilitates a Model Context Protocol (MCP) Interest Group and had started writing several paragraphs about what facilitators must do.

SEP-2149, MCP's Final process proposal for group governance created 2025-01-15, asks for less. The charter's Leadership section is a Leads/Facilitators table with five columns:

| Role | Name | Organization | GitHub handle | Term |
| - | - | - | - | - |

Diego fills one row per leader. The paragraphs on duties can go: leadership requirements and responsibilities come from the governance rules in SEP-2149 (Sections 1.1 and 1.2), which apply automatically and need not be repeated in the charter. Changes made after the SEP's finalization are not reflected in it; the current MCP specification is authoritative.